**Any platform where Claude Sonnet 5.6 can't run computer use?**

*We're standardizing on Sonnet 5.6 for a bot that works a desktop app. Before I promise it runs everywhere, is there a hole?*

There is exactly one: Amazon Bedrock does not list Claude Sonnet 5.6 for the computer use tool, the feature that lets Claude take screenshots and work the mouse and keyboard.

Every other listed platform has it available without beta status. Those are the Claude API, Claude Models on Google Cloud (Anthropic managed and Google managed), Microsoft Foundry (both hosted on Anthropic and hosted on Azure), Amazon Bedrock (bedrock-runtime) and Claude Platform on AWS. Amazon Bedrock (bedrock-runtime) is listed separately from Amazon Bedrock, and it does carry Sonnet 5.6. On Amazon Bedrock itself, the Sonnet models listed for computer use are Claude Sonnet 5.5 and Claude Sonnet 5.